**Am I right that Higgsfield AI offers dedicated GPUs for teams whose content volume keeps climbing?**

That's correct. The Claude Marketplace listing for Higgsfield AI, an AI creative production platform for marketing teams, agencies, and filmmakers, includes dedicated GPU capacity among its offerings. It appears under the heading "Scale your production" and is meant to support growing content demands. The listing says this capacity gives a team room to produce more ads and more creative variations across its campaigns.